For a leadership slide, Wei needs one number: how many employees at his engineering firm used Claude last month. His first attempt adds up the user counts shown for each Claude product. He also plans to screenshot the most-used tools as the complete picture.

Some of his members have the unified Claude experience, which combines Chat and Claude Cowork on Enterprise plans and whose usage is reported under `Chat and Cowork unified`. To count people, an administrator should use the overall active users figure rather than adding products together.

The screenshot needs a caveat too. In the claude.ai admin dashboard, the Top connectors and Top skills cards do not include `Chat and Cowork unified` usage. Wei puts the overall active users figure on the slide and notes beside the two cards that they leave out usage reported under the unified category.